**Q: How was an MCP SDK's tier supposed to be worked out? Is it just a test score?**

The test score was only one of three inputs. SEP-1730, the Model Context Protocol (MCP) proposal titled "SDKs Tiering System" and created on 2025-10-29, included a requirements matrix that computes an SDK's tier from:

1. Protocol feature support, measured by conformance tests.
2. GitHub support stats.
3. Documentation quality, which is self-reported.

The resulting tier is Tier 1 (fully supported), Tier 2 (committed to becoming fully supported) or Tier 3 (experimental). SEP-1730 now has Final status and is kept as a historical record of the accepted design, so later protocol changes are not reflected in it. The current MCP specification and its changelog hold the authoritative requirements.